Every morning a support lead at a software company sorts incoming requests by hand into billing, bugs and account issues. He would like a reusable prompt in which he only swaps in the list of buckets and the text of each request.

Anthropic's customer support solutions page shows a sample ticket-classification prompt built that way. It opens: "You are an AI assistant specialized in classifying customer support tickets." The task is to assign a ticket to the most appropriate category from a predefined list and to give the reasoning for the decision. Inputs arrive through template variables, the double-braced placeholders that are replaced with real content, each wrapped in XML tags:

```
<category_list>
{{CATEGORY_LIST}}
</category_list>

<ticket_content>
{{TICKET_CONTENT}}
</ticket_content>
```

He fills {{CATEGORY_LIST}} with his buckets and puts each new request in place of {{TICKET_CONTENT}}.